**Reading one MCP server's own output**

A line that a Model Context Protocol (MCP) server writes to stderr, the standard error stream, is not necessarily an error. Servers that run over stdio (standard input and output) may use that stream for all of their logging, so ordinary messages can appear there too. Claude Desktop saves this output per server in its log directory, in a file that follows the pattern `mcp-server-SERVERNAME.log`, where `SERVERNAME` stands for the server's name.